# How to sign out of your Claude account on every device

Claude has one control that ends all of your active sessions, meaning every place where your account is currently logged in. It is particularly useful in two situations: you forgot to log out on a shared device, or you suspect that someone has unauthorized access to your account.

**Before you start.** The control is in Settings > Account (claude.ai/settings/account) on the web version of Claude. The Claude mobile apps for iOS and Android don't currently offer it, so you need a web browser.

**Steps**

1. Go to claude.ai in a web browser.
2. Sign in to your Claude account.
3. Click your initials, which appear in the lower left corner.
4. Choose "Settings" from the menu.
5. Open the "Account" section.
6. Click the "Log Out" button.
7. Confirm your choice when the prompt appears.

**What happens next.** The logout is immediate, and it reaches every device where you were previously logged in. That includes:

- web browsers
- mobile devices
- desktop applications
- Claude Code
- Claude in your tools, such as Claude in Chrome and Claude in Slack

Phones and other mobile devices are on this list even though the iOS and Android apps can't start the logout. You trigger the action from the web version of Claude, and it signs out your mobile devices along with everything else.